An operations analyst at a nonprofit has a rough idea for a helper that would handle a recurring chore, but she is not sure of the details and expects to change her mind partway through. Jess Yan, product manager for Claude Managed Agents, describes a method suited to starting from a rough idea. She loads the Managed Agents skill in Claude Code and outlines a quick sketch of what she is looking for. After the skill is invoked, she says, Claude builds the agent while explaining its integration steps along the way, which lets her easily shift direction as needed. In "Product development in the agentic era," she writes that she now spins up bespoke agents this way for any "job to be done."